Catching errors in a new Airflow DAG before deployment is the stated purpose of the validation commands built into one Claude marketplace plugin. They accompany a guided authoring process that starts with Discover and moves through Plan, Implement, Validate and Test before ending at Iterate. The plugin offering this six-step process is Data Engineering.